**`bearer` and `basic` credentials in Claude Tag**

`bearer` and `basic` are two values of `auth.type` for a credential added to a bundle with the Claude Tag API (beta, Claude Enterprise plan). A `bearer` credential carries an API key or token in an HTTP header, and it takes `headers`, a list of objects that each have a `name` and a `value`. A `basic` credential takes `username` and `password`.

```json
{"type": "bearer", "headers": [{"name": "Authorization", "value": "Bearer $BILLING_API_KEY"}]}
```

```json
{"type": "basic", "username": "$SERVICE_USERNAME", "password": "$SERVICE_PASSWORD"}
```

The `$` names are environment variables holding your secrets.